**Q: Our Confluence space is known as ENG, so that's the ID I pass to the v2 endpoints, right?**

No, `ENG` is the space's key, and the Confluence Cloud v2 API identifies spaces by a numeric ID rather than the string key. The `confluence-api` skill reference in Anthropic's `claude-tag-plugins` repository says to look the ID up from the key using the space list endpoint:

```
GET /api/v2/spaces?keys=ENG
```

Replace `ENG` with whichever key you have; `keys` is comma-separated, so it can hold several. The same endpoint also filters by `ids`, by `type` (`global` or `personal`), by `status` (`current` or `archived`) and by `labels`.